**Who made the AI course for school staff?**

A middle school principal wants to recommend AI training to her staff. Before she sends out a link, she knows teachers will ask who built it, and whether a technology company wrote it alone without anyone from education involved.

The Claude Academy course AI Fluency for K-12 Educators answers that question directly. It is the result of a partnership between two organizations: Anthropic and Teach For America. Teach For America is a leadership development organization whose mission includes transforming education, and it played a central role in shaping the course.

In her message to staff, the principal can name both partners and say that the course came out of their joint work, drawing on research with pK–12 educators.